A `prefix_binding_mismatch` entry from the Claude API signals that a thinking block failed to match the conversation sent before it, on a preserved-thinking model such as Claude Fable 5.2. Production alerts should fire on the first such entry in each conversation and should not be based on the number of entries. A stale block fails again on every later request that replays it, so totals overstate the damage caused by a single edit.